# Questions and answers: finding methods and types in the Anthropic Go SDK

These answers apply to the Anthropic Go SDK (anthropic-sdk-go). Throughout, `client` is the SDK client and `ctx` is a `context.Context`.

**Which method returns an `*anthropic.MessageTokensCount`?**
That is `client.Messages.CountTokens(ctx, params)`, the token-counting call. It takes `anthropic.MessageCountTokensParams`, posts to /v1/messages/count_tokens and returns the count type together with an `error`.

**How do I get information about models?**
For one model, call `client.Models.Get(ctx, modelID, query)` with a string ID and `anthropic.ModelGetParams`; it sends GET /v1/models/{model_id} and returns `(*anthropic.ModelInfo, error)`. For the list, call `client.Models.List(ctx, params)` with `anthropic.ModelListParams`; it sends GET /v1/models and returns `(*pagination.Page[anthropic.ModelInfo], error)`.

**Do creating and retrieving a skill return the same type?**
Yes, each returns `(*anthropic.Skill, error)`. `client.Skills.New(ctx, params)` takes `anthropic.SkillNewParams` and sends POST /v1/skills. `client.Skills.Get(ctx, skillID, query)` takes a string ID plus `anthropic.SkillGetParams` and sends GET /v1/skills/{skill_id}.

**Is `ErrorCode` in the `shared` package with the other error types?**
No. It is `anthropic.ErrorCode`, in the `anthropic` package. The `shared` package holds `shared.ErrorResponse`, `shared.ErrorObjectUnion` and `shared.ErrorType`.

**Is `shared.ErrorType` a response type or a params type?**
It is both.

**Which error object types does `shared` define?**
They are `RateLimitErrorObject`, `PermissionErrorObject`, `OverloadedErrorObject`, `NotFoundErrorObject`, `InvalidRequestErrorObject`, `GatewayTimeoutErrorObject`, `BillingErrorObject`, `AuthenticationErrorObject` and `APIErrorObject`, each written with the `shared.` prefix, as in `shared.NotFoundErrorObject`.